Preserved thinking makes screenshot removal risky in a Claude API computer use loop. On a model that has it, taking a screenshot out invalidates every later thinking block already in the history, and a request that still contains those blocks can get a 400 error. When compaction can't be used to shorten the history, the fallback is to prune several screenshots at a time and drop the invalid blocks. Claude then carries on without that reasoning, which can cost more output tokens.